**Q: What do the Postiz commands actually cover?**

The Postiz plugin for Claude Code provides a suite of CLI (command-line interface) commands for three purposes. The first is discovering the social media accounts you have connected, which Postiz calls integrations. The second is creating multi-platform campaigns, meaning content that goes out to more than one network. The third is monitoring how your posts perform. Sample prompts in the plugin's claude.com marketplace listing line up with these areas: "List all my connected social media integrations", "Create a multi-platform campaign with a main post and follow-up comments" and "Show me analytics for my recent posts".